An old script with a hard-coded model ID ran without trouble for a long time, and now it fails although nobody edited it. The model may have been retired. A second script fails for another reason: its URL points to an endpoint that the Claude API doesn't have. The two scripts get the same status back, because the Claude API answers both a retired model ID and an invalid endpoint with HTTP 404 Not Found, error type `not_found_error`.